Amazon Bedrock and Amazon Bedrock (`bedrock-runtime`) are separate listings for per-message effort, the beta feature that changes effort mid-conversation through a `system` message with `output_config.effort`. They overlap on two models, Claude Fable 5.1 and Claude Opus 5.5. Claude Mythos 5.1 appears under Amazon Bedrock alone. Claude Fable 5.2, Claude Mythos 5.2, Claude Opus 5.6 and Claude Sonnet 5.6 appear under `bedrock-runtime` alone.